**Registering only the Okta domain is not enough**

An administrator who enters just `https://acme.okta.com` when registering Okta for Claude API Workload Identity Federation has left out the authorization server path. Federation needs a custom authorization server, including the `default` one, because Okta publishes no signing keys for tokens issued directly by the org authorization server, so external parties cannot validate them. The registered value must take the form `https://<your-domain>.okta.com/oauth2/<auth-server-id>`. Among Okta-side causes of failed exchanges, the most frequent is a mismatch in this field, the federation issuer's `issuer_url`.